A school district's IT coordinator created a custom role so that the finance team connects automatically to a budgeting tool in Claude. Then a colleague with an ordinary User role mentioned being connected too, and he wonders whether that follows from the settings.

The Compliance API (`GET /v1/compliance/activities`) shows the reach of those settings. On the `mcp_server_managed_auth_updated` activity for that MCP server, `built_in_roles_included` says whether, after the change, enterprise managed authorization (auto-connect) extends to members who hold one of the organization's built-in roles, such as User, Admin or Owner, rather than a custom role. When it is `true`, those members are reached in addition to members whose custom role grants it.

The field is reported on every change, independent of how built-in role access is configured. He can compare it with `previous_built_in_roles_included` to spot the edit that widened the reach.